**Attributing Claude API traffic to individual keys**

*We've issued a dozen Developer API keys to different teams. Total usage jumped last week and nobody admits to it. How do I see which key is responsible?*

Query the Usage and Cost Analytics API and group the results by `api_key_id`. That breaks usage out for each Developer API key, so you can follow every key separately and notice one that may have leaked. This API suits the job better than your OpenTelemetry spans do. Spans are delivered on a best-effort basis, and a caller can suppress them by turning off the sampled flag in its `traceparent` header. The Usage and Cost Analytics API also counts requests without spans, typically within 4 hours, so allow for that delay on very recent traffic.